An app developer working in Swift may want Claude to be reachable through `LanguageModelSession`, Apple's API, and not through the Claude Messages API directly. Anthropic's Swift package for this purpose is the Apple Foundation Models library. The developer should expect Apple's framework surface from it: like Anthropic's other libraries and integrations, the package does not serve as a general-purpose Messages API client.